`redacted_thinking` and `thinking` blocks can each repeat a secret, personal data or injected text, and a developer cannot read or edit what is inside them. After removing such text from a Claude conversation, delete every block of both types that comes after the first place the text appeared. If it was in `system` or `tools`, delete all of them. Setting `prefix_mismatch_behavior` to `"drop_block"` is not enough, as the blocks remain in the stored history.